# Worked Example: Getting Zoom MCP Tokens with a localhost Redirect

A developer wants tokens for the Zoom MCP server once and has no callback handler. The steps follow the OAuth setup guide in the partner-built Zoom plugin for Claude.

**Register the app.** At marketplace.zoom.us she chooses Develop → Build App, creates a General app and configures user-level OAuth. She enters `http://localhost:3000/oauth/zoom/callback` as the redirect URL, records the client ID and client secret, and adds the MCP scopes for the tools she wants.

**Authorize.** She builds the authorization URL, filling in her own values:

```
https://zoom.us/oauth/authorize?response_type=code&client_id=YOUR_CLIENT_ID&redirect_uri=YOUR_REDIRECT_URI
```

Signed in as the Zoom user who should authorize the app, she approves the requested scopes.

**Copy the code.** Because her local app does not handle the callback, the browser may report a failed page load. The `code` and `state` values are still in the browser URL, and she pastes them into Claude or her terminal. This approach uses no tunnel or third-party capture service and keeps the code on her machine. The cost is manual copying on each run, with no automatic exchange or refresh.

**Exchange it.**

```bash
curl -X POST https://zoom.us/oauth/token \
  -u "CLIENT_ID:CLIENT_SECRET" \
  -d "grant_type=authorization_code&code=CODE&redirect_uri=REDIRECT_URI"
```

She stores the returned `access_token` and `refresh_token`.

**Plan for refreshes.** The guide says to treat the refresh token as single-use, because each successful refresh can return a new one. She will save the new refresh token atomically with the new access token, drop the old one after a successful refresh, and avoid running concurrent refresh requests against the same stored token.